**Release status of Enterprise Frontier Safeguards on Amazon Bedrock**

*Is EFS on Bedrock generally available? I'm filling in the status column of our architecture doc.*

Write "beta" in that column. Enterprise Frontier Safeguards (EFS) on Amazon Bedrock is currently a beta offering. The status has a practical effect: while the beta lasts, data retention and some of the controls on Bedrock can differ from the descriptions in Anthropic's EFS guide. AWS can give you the details, so send those questions there. Your doc might also note that access and setup for EFS on Bedrock both run through AWS instead of the Claude Console.